The hook scripts of the multi-agent-swarm and ralph-loop Claude Code plugins use the same `sed` command to pull the YAML frontmatter out of their `.local.md` settings file. Frontmatter is the block of configuration lines enclosed by `---` markers at the top of the file. The command prints the lines between those markers and drops the markers themselves. In the ralph-loop stop hook it reads:

```bash
FRONTMATTER=$(sed -n '/^---$/,/^---$/{ /^---$/d; p; }' "$RALPH_STATE_FILE")
```

The swarm hook passes `"$SWARM_STATE_FILE"` instead.